**Can a Compliance API hard-delete be undone?**

*I'm automating deletes to enforce our data loss prevention rules. I figure there's a grace period if the automation removes the wrong thing?*

There is none. Content hard-deleted through a `DELETE` endpoint of the Claude Compliance API is not retained, the deletion is permanent, and no recovery window follows it. The caller of the endpoint controls that outcome.

Order the steps in your workflow accordingly. Whenever it might issue a hard-delete, have it retrieve the target content and archive it first, and only then send the `DELETE` request. If the automation picks the wrong target, that archived copy is what you can fall back on.